A portfolio manager at a credit fund has been asked by his partners what would make the firm's use of Claude produce bigger gains next year. His first instinct is to ask for more licenses.

Anthropic describes a different driver in its guide "The AI Investment Firm". In the deployments Anthropic sees, impact grows with the complexity of the work Claude can do. That complexity, in turn, grows with the access and trust the firm has extended to Claude. The chain runs from access and trust, to harder work, to larger impact. The manager's proposal can therefore ask which systems Claude can read and write, and how much of the work the firm is willing to let it finish. This is Anthropic's observation about the deployments it sees, and he should present it to the partners as such.